A wedding-planning app gave its agent packaged instructions for building seating charts. After tool execution moved to the company's servers, a developer began copying those folders onto each machine with a shell script.

The script is unnecessary. These packages are skills in Claude Managed Agents (beta): Anthropic stores them, and they are copied into the sandbox for the session. A `cloud` environment downloads them automatically. In a `self_hosted` environment the SDK does the fetching, through `EnvironmentWorker` (the Python, TypeScript and Go helper that polls for work and runs tools) or `AgentToolContext`. The skills land in `{workdir}/skills/`, a folder under the working directory.

The fetch needs two inputs, a `client` and a `session_id`. If `{workdir}/skills/` stays empty, the developer should confirm that both were supplied.